**`read_resource`**

`read_resource` is a general-purpose tool in the illustrative host sketch of SEP-2640 (Model Context Protocol Skills Extension, created 2026-04-23). The host application exposes it because skills served over MCP have no local files for an ordinary file-read tool to open. Both inputs, `server` and `uri`, are required strings:

```json
{
  "name": "read_resource",
  "description": "Read an MCP resource from a connected server.",
  "inputSchema": {
    "type": "object",
    "properties": {
      "server": {
        "type": "string",
        "description": "Name of the connected MCP server"
      },
      "uri": { "type": "string", "description": "The resource URI" }
    },
    "required": ["server", "uri"]
  }
}
```

It reads any MCP resource, so it is useful beyond skills.